# Worked example: scaffolding a plugin with `/plugin-dev:create-plugin`

The plugin-dev plugin for Claude Code, in Anthropic's claude-plugins-official repository, includes `/plugin-dev:create-plugin`, a guided command for building a plugin from scratch. Its Phase 4, Plugin Structure Creation, sets up the directory and the manifest. Suppose a user has planned a plugin with one skill, one agent and user settings.

Claude first settles on a name that is descriptive and in kebab-case (lowercase words joined by hyphens), such as `release-notes`. It then asks, "Where should I create the plugin?" and offers three choices: the current directory, `../new-plugin-name`, or a custom path.

The directories are made in bash. Every skill gets a directory of its own that will hold a SKILL.md. The `agents` and `hooks` directories are created only if needed, so this plugin skips `hooks`:

```bash
mkdir -p release-notes/.claude-plugin
mkdir -p release-notes/skills/<skill-name>
mkdir -p release-notes/agents
```

No `commands/` directory appears, because the command treats it as a legacy alternative and prefers `skills/`.

Claude next writes the plugin.json manifest from the template:

```json
{
  "name": "release-notes",
  "version": "0.1.0",
  "description": "[brief description]",
  "author": {
    "name": "[author from user or default]",
    "email": "[email or default]"
  }
}
```

A README.md template follows, then a .gitignore if one is needed, and a new git repo if the directory is new.

Two of these files come back in Phase 5, when the settings are implemented. The README receives a settings template, and `.claude/*.local.md` is added to .gitignore. Claude also creates an example `.claude/plugin-name.local.md` file as documentation, and implements settings reading in hooks or commands as needed.